Tomás, who maintains a game studio's build scripts, is halfway through writing a rule file and stops at the line that says when the rule applies. He isn't sure which words are accepted there.

In the hookify plugin from Anthropic's anthropics/claude-plugins-official repository, a rule is a markdown file with YAML frontmatter, and its `event` field takes one of five values: `bash`, `file`, `stop`, `prompt` or `all`. The hookify help's own examples show three of them in use. A rule about `chmod 777` uses `event: bash`, a rule about leftover `console.log(` calls uses `event: file`, and a reminder to run tests before finishing uses `event: stop`. Since Tomás is watching for a shell command, he picks `bash`:

```markdown
---
name: block-chmod-777
enabled: true
event: bash
pattern: chmod\s+777
---

Don't use chmod 777 - it's a security risk. Use specific permissions instead.
```